**Q: A colleague told me the CoSens plugin for Claude comes with four skills. Is that count right, and what are they called?**

Your colleague has it right. The CoSens plugin includes four skills: document, recall, remember and workflow. The document skill handles uploading authorized long files and documents so they become searchable memory. The recall skill retrieves durable project, user and decision context before substantial work. The remember skill saves short, confirmed-durable preferences, decisions, conventions and summaries. The workflow skill uses the CoSens RSI tools to reuse Recipes before a task and to learn reusable methods. Besides the skills, the plugin includes a connector to rsi.cosens.ai and five hooks.